A malformed result from the `diagnostics` tool is returned flagged as low confidence with a caveat in the support-desk as-tool run of Anthropic's single-agent-loop-kit. Malformed covers four cases: prose, a missing field, a bad confidence value and an extra field. An empty result is treated differently and counts as an error. When the serial number is absent, the call is refused before a model is ever called. These behaviours of the subagent-turned-tool were verified in the 2026-10-09 run without a model, through 5 tests in `tests/test_diagnose_device.py`.